Buying Claude through AWS Marketplace while calling the Anthropic API is the arrangement named Claude Platform on AWS, and Claude Code uses it when you set `CLAUDE_CODE_USE_ANTHROPIC_AWS`. It should not be confused with Amazon Bedrock. Using Claude models out of the Amazon Bedrock model catalog calls for `CLAUDE_CODE_USE_BEDROCK` instead. Anyone checking which Claude Code features work on the Mantle endpoint (`CLAUDE_CODE_USE_MANTLE`) can apply the availability that holds for Amazon Bedrock.